A hotel front-desk agent reads its actions from a database query with no sort order, and this week it gains a late-checkout action while guests are mid-conversation. Will either disturb the reasoning Claude has already produced?

With preserved thinking on the Claude API, replayed `thinking` blocks face a prefix check that the earlier conversation is unchanged. That check compares `tools` as a set keyed by name, so shuffling unchanged tools is harmless. Adding a tool is also safe when it carries `defer_loading: true` and nothing has referenced it yet:

```json
{
  "name": "late_checkout",
  "description": "Extend a guest's checkout time.",
  "input_schema": {"type": "object"},
  "defer_loading": true
}
```

Both allowances have conditions: reordering covers only tools whose definitions did not change, and the deferred addition covers only a tool not yet referenced. Keep at least one non-deferred tool in `tools`.